# Lint rules for requests that use the Claude computer toolset

A small linter can inspect outgoing Messages API requests during a move from the beta `computer_20251124` or `computer_20250124` tool to `computer_toolset_20260801`. The toolset is one `tools` entry that exposes desktop actions such as `screenshot` and `left_click` as member tools.

**Rule 1: no leftover fields.** Flag a toolset entry containing `name`, `display_width_px`, `display_height_px`, `display_number` or `enable_zoom`, each of which is rejected. This old entry, sent with `anthropic-beta: computer-use-2025-11-24`, has four of them:

```json
{
  "type": "computer_20251124",
  "name": "computer",
  "display_width_px": 1024,
  "display_height_px": 768,
  "display_number": 1
}
```

Its equivalent keeps zoom off, as the old entry did:

```json
{
  "type": "computer_toolset_20260801",
  "configs": { "zoom": { "enabled": false } }
}
```

**Rule 2: no computer use beta header.** The toolset does not need one. Flag `computer-use-2025-11-24` and `computer-use-2025-01-24`. In SDK code, the value arrives through `betas`, or `Betas` in C# and Go, `.addBeta()` in Java and `.add_beta()` in Rust. Remove it and switch the call from the beta namespace to the standard client.

**Rule 3: `defer_loading` in the right place.** Flag it at the top level of the entry, because it belongs inside `configs`. Flag it again if enabled members disagree, since the value has to be the same for all of them. Any other option that client toolset entries do not support is deleted.

**Rule 4: results name their toolset.** Flag a `tool_result` that answers a member call without `"toolset_name": "computer"`.

**Rule 5: two content types only.** Flag such a result if it contains anything besides `text` and `image` content.